**Q: I'm new to the claude-for-manufacturing plugin. What does the morning pulse's daily record look like when the downtime file never arrives?**

The plugin's pulse day record contract has a worked YAML example with sample data for two days: one complete, and one whose downtime export did not land. The incomplete day sets `data_complete: false`, names the missing export in `gaps`, and uses null rather than 0 for seven values. This excerpt shows them:

```yaml
data_complete: false
gaps: ["downtime export did not land; availability, OEE and downtime not computed"]
oee: null
availability: null
performance: null
downtime_by_reason: null
downtime_minutes_total: null
uncoded_share: null
loss_usd: { scrap: 380.00, downtime: null, currency: USD }
```

The seventh null is `loss_usd.downtime`, while the scrap loss beside it still has a figure. The record is written by the `morning-plant-pulse` skill, one row per site per production day.